**Hunting through autocomplete for something like a "session outputs" client. Is getting files out of a Managed Agent a different API from putting files in?**

Both directions use one namespace in the TypeScript SDK, `client.beta.files`. For input, `upload` returns a file ID that you mount through the session's `resources` array. For output, `list` and `download` retrieve what the agent wrote to `/mnt/session/outputs/` during the Claude Managed Agents session.

```typescript
import fs from "fs";

// In
const file = await client.beta.files.upload({
  file: fs.createReadStream("data.csv"),
});

// Out
const files = await client.beta.files.list({
  scope_id: session.id,
  betas: ["managed-agents-2026-04-01"],
});
for (const f of files.data) {
  if (!f.downloadable) continue;
  const resp = await client.beta.files.download(f.id);
}
```

The `downloadable` check is there because the list also holds the files that you mounted.